Claude Fable 5.2, Claude Fable 5.1, and Claude Fable 5 all support async tools in Claude Managed Agents, a beta feature with which an agent keeps working and replying while its tool calls run. Their model IDs are `claude-fable-5-2`, `claude-fable-5-1`, and `claude-fable-5`. All three versions are listed on the Claude API, on Claude Models on Google Cloud (Anthropic managed), and on Claude Platform on AWS. Requests need the beta header `managed-agents-2026-04-01`.